**Getting a literal token out of a plugin's configuration**

Suppose a Claude Code plugin sends `"Bearer sk-hardcoded-token"` to its Model Context Protocol (MCP) server. Removing it begins with documentation: the new variable goes into the README. The configuration is then switched to the `${VAR}` form and tested with the variable set. After that the hardcoded value is removed, and finally the changes are committed. The result is:

```json
{
  "headers": {
    "Authorization": "Bearer ${API_TOKEN}"
  }
}
```

This five-step order comes from the Migration Patterns in the plugin-dev MCP authentication reference.